Neither a Console Admin API key nor a key with the `read:analytics` scope is the right credential when usage and cost reports are requested on certain cloud platforms. There, a call to the beta Usage and Cost Analytics API is authenticated with credentials that belong to the cloud platform itself. Two platforms work this way: Claude Platform on AWS, and Claude Models on Google Cloud (Anthropic managed).